An operations lead runs one Model Context Protocol (MCP) server for finance, support and engineering. All the agent playbooks sit in one flat pile, and she has been thinking of renaming them with department abbreviations glued to the front so that people can see who owns what.

Renaming isn't needed under SEP-2640, the MCP Skills Extension (created 2026-04-23, status Final). A skill, meaning a directory of agent instructions with a `SKILL.md`, is located by a `<skill-path>` of one or more segments. Only the last segment is the skill's name. Any segments before it are an organizational prefix chosen by the server, and servers MAY organize skills by domain, team, version or any other axis.

```
skill://acme/billing/refunds/SKILL.md   prefix: acme/billing   name: refunds
skill://git-workflow/SKILL.md           no prefix              name: git-workflow
```

She can put the department in the prefix and leave each name as it is.